A warehouse inventory assistant stores one access token per distributor and writes it only if the database row is empty. A distributor's link ends, the distributor approves again, and calls still fail, sometimes with `401` and sometimes with `403`.

The cause lies in how tokens work in linked billing, a beta part of Claude Platform OAuth on the Claude API. A connection ties the distributor's Claude organization to one of the assistant's user profiles, and a customer's access token is valid only for the connection that issued it. Once that connection ends, its token can draw `401` `authentication_error` or `403` `user_profile_billing_not_authorized`, even though the customer has since linked again.

The insert-if-empty logic kept the old token. The assistant should overwrite the row after each new link and send requests with the new connection's access token.